**Q: Any gotchas with injecting app notices between tool calls? We're on Claude Opus 5.6 and sometimes the notice seems to have no effect.**

There is one that matches your symptom. Claude Opus 5.6 might ignore a mid-conversation `role: "system"` message (an operator instruction appended to `messages[]` in the Claude API) when it follows tool results and doesn't say where it came from. Begin your application's text with a line that names its origin:

```json
{"role": "system", "content": "This app received the following while you were working. The deploy target changed to staging."}
```

The opening sentence, "This app received the following while you were working.", identifies the application as the sender. The usual placement rule still holds: the message must be last in `messages` or be followed by an `assistant` turn.